**Part-number normalization in `daily-production-report`**

The `daily-production-report` skill in the Claude for Manufacturing plugin handles parts that the production plan and the MES (manufacturing execution system) output spell differently, such as `PN-4471-B` and `4471B`. Claude neither matches them silently nor refuses to match. A normalization, a mapping between spellings, is used as it stands if already approved in the consolidated dataset or on the plant profile's `### Approved normalizations` list. Any other match shows its variance labelled provisional, with both spellings verbatim beside it, and Claude asks for a yes on each. Until then the rows, and any total built on them, stay provisional.